The `source` argument of the `anthropic_beta_plugin_marketplaces` data source, in the Anthropic Terraform provider, limits results to plugin marketplaces with the given source. `manual` matches those whose Plugins are uploaded. `github`, `gitlab` and `public_git` match those synchronized from a Git repository. A fifth available value, `directory`, refers to Anthropic's own catalog, which this data source never lists. To return only marketplaces with uploaded Plugins:

```hcl
source = "manual"
```